Ravi dropped a file named `my-skill.md` straight into his plugin's `skills/` folder, started his agent, and couldn't find the skill in the `skills` list of the init message.

His layout doesn't match what a Claude Code plugin expects. Each Agent Skill under `skills/` gets a subdirectory of its own, and the file inside is named `SKILL.md`:

```text
my-plugin/
└── skills/
    └── my-skill/
        └── SKILL.md
```

Ravi creates the `my-skill` folder, moves his file into it and renames it, producing `skills/my-skill/SKILL.md`. A second skill would get a second subdirectory with its own `SKILL.md`. He then loads the plugin through the Claude Agent SDK, pointing the path at `my-plugin/`, and checks the init message for the namespaced entry `my-plugin:my-skill`. Claude can invoke the skill autonomously, or Ravi can send `/my-plugin:my-skill` as the prompt.